**The `server_tool_use` start event has no pattern in it. Where did the input go?**

*Streaming from the Claude API with regex tool search. I expected the whole call in one event.*

The input comes one step later. A streamed tool search opens with `content_block_start`, which in this example carries the block type, ID and tool name. The search pattern follows in `content_block_delta` as an `input_json_delta`, inside `partial_json`:

```sse
event: content_block_start
data: {"type": "content_block_start", "index": 1, "content_block": {"type": "server_tool_use", "id": "srvtoolu_xyz789", "name": "tool_search_tool_regex"}}

event: content_block_delta
data: {"type": "content_block_delta", "index": 1, "delta": {"type": "input_json_delta", "partial_json": "{\"pattern\":\"weather\"}"}}
```

Both events share `index` 1, which ties the delta to its block. Once the pattern has streamed, expect a pause while the search runs on the server, followed by the results.